# Questions before uploading a custom skill to Claude

A custom skill is a folder whose `skill.md` file tells Claude how to handle one workflow. It is uploaded as a ZIP file. Skills need code execution enabled and are available on Free, Pro, Max, Ultra, Team and Enterprise plans.

**What should be at the top level of the ZIP?**
The skill folder. Opening `my-skill.zip` should show `my-skill/`, with `skill.md` and `resources/` inside it.

**Can I select the files and compress them without the folder?**
No. Files placed directly in the ZIP root are an incorrect structure, and so is a skill folder that sits in a subfolder.

**Does the folder name matter?**
Yes. It should match the skill's name.

**What should I check before uploading?**
Four things: `skill.md` reads clearly, the description accurately reflects when Claude should use the skill, all referenced files exist in their correct locations, and example prompts cause Claude to invoke the skill appropriately.

**Why does the description get its own check?**
Claude uses it to decide when to invoke the skill. It should be specific about the situations where the skill applies.

**My skill has a `REFERENCE.md` file. Is putting it in the folder enough?**
Mention it in `skill.md` as well. Extra files hold content that is too much for one `skill.md`, such as material for specific scenarios, and the reference helps Claude decide whether to access the file when executing the skill. Include it when you verify that referenced files are in place.